Suspicion of exposure is enough reason to rotate at once, and a secrets manager is the right home in the meantime and afterward. Neither a sandbox image nor an environment file should contain the value. These rules are yours to carry out when you run self-hosted Claude Managed Agents workers (beta), and they apply to the credential that authorizes work queue polling and result submission: the environment service key, `ANTHROPIC_ENVIRONMENT_KEY`.